**`invalid_grant` on a retried Claude sign-in refresh**

`invalid_grant` is what a retried refresh returns when the earlier request had in fact completed, and the remedy is to sign the person in again. For signing in with Claude (a Beta Service), a retry is appropriate after no response, a 429, or a 5xx. It uses the same `refresh_token` and waits at least as long as any `retry-after` header says. Refreshes go out one at a time, and a token that a response already replaced isn't sent again, since that might also end the newest tokens.